A plugin marketplace that your repository declares won't show up in a Claude Code cloud session running in an Anthropic-hosted environment, even when the declaration is committed and arrives with the fresh clone. The session skips adding them. The setting affected is `extraKnownMarketplaces` in the repo's `.claude/settings.json`. For a self-hosted environment, where sessions run on your organization's own runners, the answer depends instead on which repository's settings apply there.